**I assumed the HR plugin for Claude Cowork was just a recruiting thing. We're a small people team that does a bit of everything, so is it any use to us outside hiring?**

It covers more than hiring. The Human Resources plugin for Claude Cowork is built for people operations broadly: recruiting, onboarding, performance reviews, compensation analysis and policy guidance. Recruiting is one part of it, served by skills such as `/recruiting-pipeline`, which tracks and manages recruiting pipeline stages.

One caveat on access: if an admin manages plugins for your organization, the Human Resources plugin may not be available to you yet.